How does an MCP server, a hook or a skill end up in a session that Claude runs in Slack? It arrives as a component of a plugin, and the plugin is loaded by something attached to that channel or workspace: a Claude Tag Bundle. Review a plugin before adding it, because the addition executes code, with the plugin's hooks and MCP servers running in sessions that use the Bundle. Claude Enterprise organizations can make the change through the Claude Tag API, which is in beta and unavailable to other organizations.